Whether Go code creates, fetches, updates or archives a memory store with the Anthropic Go SDK, it receives the same kind of value. The beta methods `client.Beta.MemoryStores.New`, `Get`, `Update` and `Archive` all produce `*anthropic.BetaManagedAgentsMemoryStore`. Asking for a listing gives a page of stores instead, because `client.Beta.MemoryStores.List` produces `*pagination.PageCursor[anthropic.BetaManagedAgentsMemoryStore]`.

```go
// query is an anthropic.BetaMemoryStoreGetParams
// store is *anthropic.BetaManagedAgentsMemoryStore
store, err := client.Beta.MemoryStores.Get(ctx, memoryStoreID, query)

// listParams is an anthropic.BetaMemoryStoreListParams
// page is *pagination.PageCursor[anthropic.BetaManagedAgentsMemoryStore]
page, err := client.Beta.MemoryStores.List(ctx, listParams)
```